**I want a test that detects dropped thinking blocks. Can I call Claude API token counting and read the list of drops from its response?**

No. Token counting on the Claude API returns no `input_transformations` array, so its response doesn't say which thinking blocks were dropped. It just omits them from the count.

To see the list, send a Messages request to a model with preserved thinking, such as `claude-opus-5-6`, with the beta header `anthropic-beta: thinking-binding-controls-2026-08-01` and `thinking.block_binding.prefix_mismatch_behavior` set to `"drop_block"`. That response carries `input_transformations` beside `usage`, with entries like this:

```json
{
  "type": "thinking_dropped",
  "path": "messages.1.content.0",
  "reason": "prefix_binding_mismatch"
}
```

Fail your test only on the reason `prefix_binding_mismatch`, which means that the content before the block differs from what the block recorded.